**Q: We keep AGENTS.md files in subfolders. I figured that each time Claude Code reads a file, the agents-md plugin climbs to the filesystem root again and skips oversized ones. Is that how it works?**

Neither happens. Under `claude-md-or-agents-md` and `claude-md-and-agents-md`, the two modes that load `AGENTS.md`, a `Read` of a file under the session's project root makes the mod walk only the directories strictly between the root and that file. It calls `$.fs.ancestors` with `below: root`, matching the directories the engine walks for a nested `CLAUDE.md`.

The `AGENTS.md` files that qualify are attached as `context` after the tool result, whatever their size. Each is framed byte for byte as the engine frames a nested `CLAUDE.md`:

```
Contents of <path>:
```